**Validators ignore unknown keywords, so why does Claude reject my ArkType schema?**

*I attach extra metadata with `.configure()`, and the error quotes one of my keys.*

Claude's structured outputs reject most keywords that aren't part of JSON Schema, returning a 400 error that names the keyword. OpenAPI's `nullable` and a custom `x-order` are typical examples. ArkType's `.configure()` is one known source of such keywords. Others are Zod's `.meta()`, Pydantic's `json_schema_extra`, and an MCP server's schema that you send as a strict tool (`strict: true`). The Python and TypeScript helpers for JSON outputs move these keywords into `description`, but you must remove them yourself from strict tools and raw schemas. On Claude 5.5 and earlier models, some rules and limits differ.